Five kinds of work open up to an AI agent that has direct access to CloudBees Unify, the DevSecOps platform. They are reviewing security findings and policy results, orchestrating releases, managing feature flags and how they are targeted, running and troubleshooting workflows, and inspecting components and environments. The Claude marketplace lists a connector that provides this access, the CloudBees Unify MCP Server.